Daniel, a freelance data consultant on Claude's Max plan, has his client work organized in setups he built months ago. Hearing about a redesign, he wonders whether those will change under him in the middle of an engagement, and whether he can get the new version sooner if he decides he wants it.

When Claude Code's redesigned projects entered beta on September 17, 2026, Anthropic said that existing projects on Pro and Max would stay as they were for the time being and would be upgraded later. Daniel's existing projects were therefore left unchanged at launch, with an upgrade planned for a later point. Anthropic also offered a waitlist for earlier access, which was the route for someone like Daniel who preferred to get the redesigned version ahead of that upgrade.